A Session in Claude Managed Agents, served at `/v1/sessions`, is a stateful interaction with an agent. It brings together three inputs: the ID of an agent that was created beforehand, an environment (the template for provisioning containers), and initial instructions. What a session produces is an event stream, which carries the conversation in and out.